Hannah tests a group of Claude agents for a museum's catalog research from a new account on a lower rate-limit tier. Her runs take longer than a colleague's, yet nothing fails and no error appears.

She is running the Claude Cookbook recipe "Multi-agent teams under latency pressure and budgets", in which a lead agent and up to four helpers work in parallel. That puts up to five agents calling the Claude API at once, so the recipe lists rate-limit headroom as a prerequisite. On a lower tier, the automatic retries of the Anthropic Python SDK show up as extra wall-clock time rather than as errors. Those retries are therefore one possible cause of her slow, error-free runs. Since the recipe is about elapsed time, she should make sure her rate limits leave room for five simultaneous callers before comparing timings.